**Migration note: moving from a `self`-only roster to a two-tier research setup**

A Claude Managed Agents (beta) research agent often begins by delegating only to copies of itself. Its `multiagent` value in the Python SDK looks like this:

```python
multiagent={"type": "multiagent_20261001",
            "subagents": {"type": "enabled", "predefined_agents": [{"type": "self"}]},
            "workflows": {"type": "enabled"}}
```

Copies use the same model as the coordinator. Delegated research is mostly searching, reading and extracting, with many input tokens and little hard reasoning, so a smaller model can do it. Three changes make the move.

**1. Create the worker before the lead.** Call `client.beta.agents.create(name="Web researcher", model="claude-haiku-5-5", ...)` and keep the result as `worker`. The lead, on `claude-opus-5-6`, is created afterward and refers to `worker.id`. Claude Sonnet 5.6 is the alternative to Claude Haiku 5.5 when the worker needs more judgment.

**2. Write the worker's two texts.** The `description` presents it as fast, low-cost and read-only, and says to give it one well-scoped question. The `system` prompt confines it to exactly that question and asks for concise findings, each claim carrying a source URL or file path.

**3. List the worker in two places.** `subagents` configures delegation to threads, the context-isolated streams where spawned agents work. `workflows` configures workflow runs, which suit jobs with many pieces. Each of the two has its own `predefined_agents` list and its own `inline_agents` setting.

```python
"subagents": {"type": "enabled", "predefined_agents": [worker.id, {"type": "self"}],
              "inline_agents": {"type": "disabled"}},
"workflows": {"type": "enabled", "predefined_agents": [worker.id],
              "inline_agents": {"type": "disabled"}}
```

With the ID in both lists and inline agents disabled in both, reading goes to the cheaper worker in threads and in runs. The client still creates one session and reads one stream.